**Q: I'd prefer hourly checks through cron over a long-running process. Can I just drop the Accounting Email Listener from claude-agent-sdk-demos into my crontab as it ships?**

Switch modes first. By default the email-agent demo's Python script runs continuously, while single run mode, which runs once and exits, is the one suited to cron. Enable `listener.run_once()` in the `main()` function of `accounting_email_listener.py`.

Then run `crontab -e` and add an hourly entry that changes into the email-agent directory and launches the script:

```bash
0 * * * * cd /path/to/email-agent && /usr/bin/python3 accounting_email_listener.py
```

Here `0 * * * *` is the hourly schedule, and `/path/to/email-agent` stands for the location of your own email-agent directory.